A field engineer uses Claude Code on a remote Linux machine over an unreliable SSH link. Whenever the connection stalls, Claude Code hangs in the middle of its work, so she has taken to giving it only short tasks.

The freeze happens because the terminal has stopped reading output. Setting `CLAUDE_CODE_NONBLOCKING_STDOUT` to `1` makes Claude Code write terminal output through a second, non-blocking file descriptor, so a terminal that stops reading can't freeze the session. A paused tmux control-mode pane is another case it covers.

```bash
export CLAUDE_CODE_NONBLOCKING_STDOUT=1
claude
```

The variable needs Claude Code v2.1.261 or later. It applies on macOS, Linux and WSL, and only when stdout is a terminal. Adding the `export` line to `~/.bashrc` on the remote machine sets it for every session there.